**Total beginner question: `ant` is on my laptop now, so how does it know which Claude account is mine?**

You tell it by signing in. `ant` is Anthropic's command-line tool for the Claude API, and its sign-in command is:

```bash
ant auth login
```

A browser opens and takes you through an OAuth flow, which is a web-based authorization, against the Claude Console. The credentials that result are stored locally, and the CLI uses them when it calls the API, for example on `ant messages create`.

That flow relies on a browser. If you later work on a host that has none, the CLI has authentication options for that case, and it supports other ways of authenticating, such as an API key.